**Extracting details from photos**

A pipeline that sends a product photo plus written instructions and expects a text label back fits the input and output pattern "text and images → text". Claude Haiku 5.5 follows that pattern, so its responses are text even when the prompt contains images. When judging what the model knows, use June 2026, the date given for its reliable knowledge cutoff as well as its training data cutoff.